**I've seen `agent` passed as a string in one Managed Agents example and as an object in another. Which one is right?**

Both are valid. The required `agent` field on a Claude Managed Agents session create request accepts three forms, and each refers to an agent that already exists:

1. A plain ID string such as `"agent_abc123"`, which resolves to the agent's latest version.
2. A pinned object, `{type: "agent", id, version}`, which selects one specific version.
3. An override object, `{type: "agent_with_overrides", id, version?, ...}`, which changes `model`, `system`, `tools`, `mcp_servers` or `skills` for that session only. Its `version` is optional.

Pick the string to follow the newest configuration, the pinned object to hold a version steady, and the override object for a one-off variation.